Jun's sidebar at claude.ai/code holds forty finished tasks, and finding today's work means scrolling past all of them. He hesitates to delete anything, because deleting a session can't be undone and he sometimes revisits old fixes.

Archiving suits this situation. Archiving a Claude Code cloud session takes it out of the sidebar's session list in a way that can be reversed. Jun hovers over a session in the sidebar, opens its **⋯** menu, and selects **Archive**.

When he later needs one of those sessions, he visits the archived sessions list at https://claude.ai/code/sessions?surface=archived. There he hovers over the session, opens its **⋯** menu, and selects **Unarchive**, which returns it to the sidebar's session list.